**A two-month-old snapshot that hasn't expired**

Listing history for a coding-conventions entry that was last edited long ago may turn up records well past the 30-day mark. In Claude Managed Agents memory stores (beta), age alone doesn't remove a snapshot that ranks among the recent ones for a memory that still exists. Infrequently changed memories might therefore keep older history. This is the live-memory exception to the 30-day retention of memory versions, the immutable records created on each mutation.